Grant reports from a nonprofit's research agent keep arriving without their figures. The agent's loop was written for fast tools and exits as soon as Claude stops asking for tool calls. The slow data pull finishes minutes later with nobody to deliver it.

The data pull uses async tools on the Claude Messages API: the application answers the call with a `tool_result` whose `status` is `"running"` and owes Claude a second result later. Claude can end its turn in between, with `stop_reason: "end_turn"`. A loop that stops there never sends the result of the running call.

Change the exit condition so that the loop keeps going until no call is running. The API doesn't report which calls are running, so the application keeps that list itself. After `end_turn` with calls still open, wait for a result and send it in a `user` message.